`/call-list` is a command in Anthropic's Small Business plugin that needs HubSpot to start. Three kinds of connector add to it. Mail, meaning Gmail or Microsoft 365, adds email context. Google Calendar adds the calendar blocks. Apollo or Clay adds company fit, which is metered, and the owner is asked about it once.